"If I ever see this message again, I'll reuse this work I already did" sums up the logic Claude follows when it keeps processed input. To make that possible, a message has to be stored alongside the tokenizing, embedding and context work done on it, so that identical content in a later request leads straight to the saved result. The structure holding these pairs, much like a lookup table, is the prompt cache.